JSON outputs and strict tool use were the two modes of structured outputs, the Claude API feature for guaranteed schema conformance, when it launched in beta on November 14, 2025. JSON outputs served structured data responses. Strict tool use served validated tool inputs. At launch, either mode could be used with Claude Sonnet 4.5 or Claude Opus 4.1, and the beta was enabled with the header `structured-outputs-2025-11-13`.